**Three Claude Code administration settings in the Compliance API**

`claude_code_managed_settings_group_based` reports whether groups of members have their own Claude Code managed settings, in place of one configuration for the organization. `claude_code_metrics_logging_enabled`, the admin setting "Claude Code analytics", reports whether Claude Code sends usage metrics for the organization's analytics. `claude_enterprise_claude_code_zero_data_retention_enabled` reports whether zero data retention applies to Claude Code. That last setting is reported for Claude Enterprise organizations and describes the arrangement at the organization level. All three are booleans in the effective organization settings at GET `/v1/compliance/organizations/{organization_id}/settings`.